When members of a Claude Enterprise organization submit connector requests, approving or denying them through the beta Connectors API takes an Enterprise Admin API key with `write:connector_requests`; setting or removing a block uses that same scope. Reviewing the requests, the blocks, the organization's connectors and what each custom role permits on them is granted by `read:connectors`.